Unless the person saving opts out, a statement recorded about a security control in claude.ai comes with a deadline counted from the moment it is saved, and the count is 90 days. Opting out means choosing to save with no end date, in which case none is set. This is the end date rule for attestations, the statements that people record on the Security posture page.